**Before overwriting anything, I want to log a project's existing tags. What comes back if it has none?**

An empty map: `tags` is `{}` for an untagged project. To read a claude.ai project's tags through the Admin API (beta, Claude Enterprise), call `retrieve` with the project ID, using an Enterprise Admin API key that has `read:project_tags`. With the Python SDK:

```python
import anthropic

client = anthropic.Anthropic()

project_tags = client.beta.organization.apps.projects.tags.retrieve(
    "claude_proj_01KGp4eZNug9ri4kE35RSppq"
)

for key, value in project_tags.tags.items():
    print(f"{key}: {value}")
```

You get a `project_tags` object with `claude_project_id` and `tags`, the same form that setting tags returns, so one parser handles both. The call also serves to confirm a change after you've made it.